Comparing an AI's answer with trustworthy sources, or setting the AI aside and asking a person you trust, gives you a check that does not come from the model itself. Neither approach is foolproof, and the same holds for tactics used with the AI directly, such as rephrasing a question. Anthropic recommends both outside checks when an AI model like Claude seems to be telling you what you want to hear, the behavior known as sycophancy.